A logistics company runs agents that book freight through carrier APIs. During a cleanup, an engineer renamed the folder that holds the agents' saved logins from `cma-server/prod/` to `freight/prod/`. After that, the older logins could not be found.

On a self-hosted Claude Managed Agents server, the `secret_store` section sends each new vault credential's secret to an external secret manager, and its settings should be chosen once. The server stops finding secrets that it wrote earlier after any of these changes:

- Removing the `secret_store` section.
- Changing `type`, `prefix`, `region`, `project`, `vault_url`, `mount`, or `namespace`. The last two are optional HashiCorp Vault settings.
- Pointing `address` at another Vault.

Only restoring the old values makes those secrets findable again, so the engineer puts the original prefix back:

```yaml
secret_store:
  type: aws_secrets_manager
  region: us-east-1
  prefix: cma-server/prod/
```